Every Friday, Callum presents numbers to the founders of a subscription coffee business. As operations manager he wants one PostHog view for that meeting, with the most important figures first and last quarter's abandoned views cleared away. He asks what Claude's PostHog connector offers for this.

Its Claude marketplace listing describes building and managing dashboards, and it lists seven dashboard tools:

```
dashboard-create
dashboard-get
dashboards-get-all
dashboard-update
dashboard-delete
dashboard-reorder-tiles
add-insight-to-dashboard
```

The names line up with Callum's plan. `dashboard-create` corresponds to the new Friday dashboard, `add-insight-to-dashboard` to filling it, and `dashboard-reorder-tiles` to putting the key figures first. `dashboards-get-all` and `dashboard-get` correspond to looking over what already exists, while `dashboard-update` and `dashboard-delete` correspond to revising or removing the old ones. Two names break the `dashboard-` pattern: the plural `dashboards-get-all` and the verb-first `add-insight-to-dashboard`.